**Updating Python annotations after switching Claude async tools to the beta call**

Adding a beta feature such as server-side `fallbacks` sends a Python async-tools loop through `client.beta.messages.create`, and its annotations follow. The tool list changes from `ToolUnionParam` to `BetaToolUnionParam`, the conversation from `MessageParam` to `BetaMessageParam`, results from `ToolResultBlockParam` to `BetaToolResultBlockParam`, and response content from `ContentBlock` to `BetaContentBlock`. The import path moves from `anthropic.types` to `anthropic.types.beta`.

```python
from anthropic.types.beta import BetaMessageParam

messages: list[BetaMessageParam] = [{"role": "user", "content": "Run the tests of the api package."}]
```